When Python Agent SDK code builds a `PermissionUpdate` of type `"addRules"`, `"replaceRules"` or `"removeRules"`, it needs a way to describe each individual rule. A rule always names a tool through a `tool_name` string, and it may also carry a `rule_content` string, which is `None` if omitted. The dataclass that holds these two values is `PermissionRuleValue`, and it cannot be constructed without `tool_name`.

```python
rule = PermissionRuleValue(tool_name="Bash")
update = PermissionUpdate(type="addRules", rules=[rule], behavior="ask")
```